**Q: What skills come with the claude-tag-oncall plugin?**

There are six. The plugin lives in Anthropic's claude-tag-plugins GitHub repository and gives @Claude in Slack its oncall skills:

- `oncall-init` does the one-time setup in a team's monitoring channel.
- `incident-init` loads the team's context into a new incident channel.
- `incident-investigate` investigates alerts, incidents and customer-reported problems.
- `incident-sitrep` posts status reports while an incident is live.
- `incident-postmortem` writes the postmortem after mitigation.
- `oncall-handoff` produces the report at rotation change.

The first and last names start with `oncall-`, and the four that deal with incidents start with `incident-`.